**Q: Are "events" in Claude Managed Agents just logs that the agent emits?**

That picture covers only part of it. In the Claude Managed Agents beta, events are the messages exchanged between your application and the agent, so the term describes the conversation between the two and not a one-way log.

Examples include user turns, tool results and status updates. When your application gives the agent an instruction as a user turn, that message is an event, and so is an update on status.

Events are one of the four core concepts, along with the agent (model, system prompt, tools, MCP servers and skills), the environment (where sessions run) and the session (a running agent instance performing a task).